`anthropic::Result<()>` is the return type of `main` in the Claude API quickstart for the Anthropic Rust SDK. The function is `async`, is annotated with `#[tokio::main]`, and finishes with `Ok(())`. Between those points the `?` operator propagates errors twice: once on `Client::from_env()`, which creates the client, and once on the awaited request.

```rust
#[tokio::main]
async fn main() -> anthropic::Result<()> {
    let client = Client::from_env()?;
    let params = MessageCreateParams::builder()
        .model(Model::ClaudeOpus5_6)
        .max_tokens(1000)
        .messages([MessageParam::user("What is a prime number?")])
        .build();
    let message = client.messages().create(params).await?;
    println!("{}", message.text());
    Ok(())
}
```